Marcus administers developer tooling for a game studio that is reorganizing. One of the places where the Claude API sends trace data now has to cover a different set of workspaces, and another is being retired altogether.

Both jobs use the same Claude API path, with different HTTP methods. Each place is a telemetry destination, an OpenTelemetry destination registered for the organization. For the first one, Marcus sends an update, which is a `POST` to the destination's own path:

```
POST /v1/organizations/telemetry_destinations/{destination_id}
```

An update can change the destination's settings, its state, or which workspaces it covers. For the retired one, he sends a `DELETE`:

```
DELETE /v1/organizations/telemetry_destinations/{destination_id}
```

Deleting removes the destination and its workspace list together. If Marcus only wanted to stop deliveries, he could use the update to set the state to disabled instead.